`events:` is the top-level key of the YAML body that kicks off a session loop in Anthropic's `ant` CLI for Claude Managed Agents (beta). It holds a list with one item of `type: user.message`. That item's `content` list has an entry of `type: text` whose `text` field is the prompt. The body reaches the command as a heredoc, the command's own stdout is discarded with `> /dev/null`, and `$SID` is the session ID:

```sh
ant beta:sessions:events send --session-id "$SID" > /dev/null <<'YAML'
events:
  - type: user.message
    content:
      - type: text
        text: Summarize the repo README
YAML
```